**I assumed every Claude-generated file maps to exactly one chat, so I'm using `claude_chat_id` as a required foreign key. Safe?**

No, for two reasons. In the Claude Compliance API's metadata response for a Claude-generated file (`GET /v1/compliance/apps/chats/generated-files/{claude_gen_file_id}`), `claude_chat_id` names the chat that the file belongs to, but several chats can use the same file. In that case the field gives you just one of those chats, not the full set. The field can also be null, which happens when no chat is recorded for the file. Make the column nullable, and don't read the value as the only chat that uses the file.